**Q: I can't find `ConnectorRequestBlocks.New` in the Anthropic Go SDK. How do I put a block in place, and how do I lift it later?**

The method is called `Set`. The beta resource `client.Beta.Organization.ConnectorRequestBlocks` in anthropic-sdk-go has no `New` or `Update` method. `Set` sends POST /v1/organizations/connector_request_blocks/{directory_connector_id} and returns `*anthropic.BetaConnectorRequestBlock`. To remove the block, call `Delete`, which sends DELETE to the same path and returns `*anthropic.BetaDeletedConnectorRequestBlock`.

```go
var setBody anthropic.BetaOrganizationConnectorRequestBlockSetParams
block, err := client.Beta.Organization.ConnectorRequestBlocks.Set(ctx, directoryConnectorID, setBody)

var deleteBody anthropic.BetaOrganizationConnectorRequestBlockDeleteParams
deleted, err := client.Beta.Organization.ConnectorRequestBlocks.Delete(ctx, directoryConnectorID, deleteBody)
```

Both take a `context.Context` followed by the `directoryConnectorID` string, and both return an `error` as their second value.